**`user.define_outcome` on a self-hosted server**

`user.define_outcome` is the event used for outcomes in Claude Managed Agents, the feature in which a grader checks the agent's work against a rubric. A self-hosted Claude Managed Agents server doesn't offer outcomes, and it answers this event with a `400` error. Describe the task in a `user.message` event instead. In Python, with the Anthropic SDK pointed at your server through `ANTHROPIC_BASE_URL` and `ANTHROPIC_API_KEY`:

```python
import os

from anthropic import Anthropic

client = Anthropic()

client.beta.sessions.events.send(
    os.environ["SESSION_ID"],
    events=[
        {
            "type": "user.message",
            "content": [
                {"type": "text", "text": "List the files in the working directory."}
            ],
        },
    ],
)
```